A messaging administrator at a sales organization is adding Claude to staff email through the company's pass-through proxy. The sample test requests he has use Claude Sonnet 4.5, and he wonders whether to keep their version endings when he switches models.

He should drop them. The Claude Office add-in's model check for Outlook runs against Claude Opus 4.7 or Claude Sonnet 5 (or newer), and the `claude-for-msft-365-install` setup wizard gives the IDs for each value of `gateway_api_format`, the wire format the gateway speaks.

For `bedrock`, the ID is `us.anthropic.claude-opus-4-7` or `us.anthropic.claude-sonnet-5`, with no `-v1:0` suffix, unlike `us.anthropic.claude-sonnet-4-5-20250929-v1:0` in the Sonnet 4.5 example. For `vertex`, the ID is `claude-opus-4-7` or `claude-sonnet-5`, with no `@` date, unlike `claude-sonnet-4-5@20250929`. In both formats the model ID goes in the URL path, so the Bedrock path becomes `<gateway_url>/model/us.anthropic.claude-sonnet-5/invoke`.